**Q: A coworker told me I don't need the session id anymore to attach to a Claude Code session or read its logs. Is that true?**

Your coworker is right, as of Claude Code 2.1.290. That release added name-based forms of two commands:

```bash
claude attach <name>
claude logs <name>
```

In both, part of a session name works in place of the session id. You don't have to look up the id, and you don't have to type the whole name either, since a portion of it is accepted. The rule is the same for `claude attach` and for `claude logs`, and both forms were introduced together in version 2.1.290 of Claude Code.